**Q: Does RingCentral Phone in Claude have anything for finding people, like my contacts or the directory?**

It does. Looking up contacts is one of the capabilities described on the RingCentral Phone listing in the Claude marketplace, and five of the plugin's listed tools relate to contacts and the directory. Three have contacts in their names: `platform_list_contacts`, `platform_list_favorite_contacts` and `platform_read_contact`. The other two refer to directory entries: `platform_list_directory_entries` and `platform_read_directory_entry`. RingCentral Phone is a beta designed for individual users who manage their personal RingCentral communications from Claude, and the contact and directory tools sit alongside its tools for calls, SMS and voicemail.